A graduate student has a sandbox manager running in Docker on his Mac and wants to query it from his normal terminal. He wonders where the command-line tools are supposed to live if the terminal cannot reach the service.

Anthropic's openshell-policy quickstart answers this with an ops container. The NVIDIA OpenShell gateway sits on the network of Docker Desktop's Linux VM, and nothing on the Mac itself can reach that network. So four tools run in a container beside the gateway: the OpenShell CLI, the prover (OpenShell's solver that checks a policy against its signed ceiling), the `ant` CLI, and agentpolicy, the quickstart's own code.

The wrapper `scripts/ops <command>` runs any command inside that container. The repository is mounted there at its own path, so its files appear at the same location as on the Mac. For example:

```sh
scripts/ops openshell status
```